A `cache_control` marker, the Claude API's prompt caching breakpoint, is accepted on any member `tool_use` or `tool_result` block of a turn that forms a computer use or browser use batch action. Wherever it appears within the batch, it takes effect at the batch's end. Several markers in one batch therefore behave as a single breakpoint, yet each one is counted against the four breakpoints allowed per request. Use no more than one in any turn.